**Practice problems: reading Claude Tag API lookup results**

These exercises cover lookups by Slack ID in the Claude Tag API (beta header `experimental-claude-tag-2026-10-21`, Claude Enterprise organizations only), which manages Claude Tag settings for Slack channels and workspaces. A lookup is a filtered list request: List Slack Workspaces with `slack_workspace_id`, or List Slack Channels with `slack_workspace_id` (required) and `slack_channel_id`. Each problem assumes that all of the request's filters were sent.

**Problem 1.** List Slack Channels returns one item. What do you know?

*Answer:* The channel is set up, meaning that Claude Tag holds a settings record for it. The item gives you the channel's ID in this API.

**Problem 2.** The list is empty, yet the channel is visible in Slack. Is something broken?

*Answer:* No. The channel isn't set up under those IDs, and only channels with a settings record are listed. Slack keeps the full channel list. One more possibility is worth checking: a channel shared with a whole Enterprise Grid might be stored under the Grid's ID.

**Problem 3.** List Slack Workspaces returns `404`. Does that prove the workspace doesn't exist?

*Answer:* It doesn't. A lookup returns `404` when the workspace isn't yours or is a Grid workspace that isn't set up. A workspace that you don't own also looks identical to a nonexistent one. Ownership lasts while the connection that an organization owner made in claude.ai is active.

**Problem 4.** Name the two List Slack Channels filters in Go and in PHP.

*Answer:* Go uses `SlackWorkspaceID` and `SlackChannelID`, as C# does. PHP uses `slackWorkspaceID` and `slackChannelID`. Java, for comparison, uses `slackWorkspaceId` and `slackChannelId`.